**Q: I archived a Claude project last month, and now the work is back on. It's gone from my sidebar. How do I get it back?**

An archived project is hidden from the sidebar, so open it from the Projects page instead and click **Unarchive**. Then tell Claude in the project conversation which work to pick up.

That last step matters because archiving also archived the project's cloud threads, the cloud sessions Claude started for its tasks, and stopped any that were running or watching a pull request. A message such as "Pick up the lint config migration" tells Claude where to resume. Projects are in public beta on Pro, Max, Ultra, Team, and Enterprise plans.